On Amazon Bedrock (bedrock-runtime), the Resumable Messages beta lets a paused Claude turn continue in another Messages API request. Eleven models are covered:

- Fable: Claude Fable 5.2, Claude Fable 5.1, Claude Fable 5
- Mythos: Claude Mythos 5.2, Claude Mythos 5.1
- Opus: Claude Opus 5.5, Claude Opus 5, Claude Opus 4.8
- Sonnet: Claude Sonnet 5.5, Claude Sonnet 5
- Haiku: Claude Haiku 5.5

Calls have to use InvokeModel, because Converse isn't supported for this feature. AWS GovCloud doesn't offer it.